**Does the client always get the same advice that the agent gets?**

*We log what the advisor tells our Claude Managed Agents agent so we can debug bad runs. I plan to change only the agent's main model, so the logging is safe, right?*

Not necessarily. The advisor is a second model that the agent consults, and with some advisor models the agent reads the full advice while your client sees only a placeholder.

Changing the main model can lead you there indirectly. The agent's model and the advisor's model must form a valid pair, and the new model might pair only with an advisor of the placeholder kind. You would then have to switch advisors, and your logs would hold placeholders. Because your code reads the advice, check how consultations work in Claude Managed Agents (beta) before you change either model.